**Q: As I remember it, Delaware LLCs and LPs skip the annual report and just pay a flat tax in June. Does the entity-compliance skill say the same?**

It does. According to the entity-compliance skill in Anthropic's corporate-legal plugin, neither a Delaware LLC nor a Delaware LP is required to file an annual report, and each owes a flat $300 annual tax due June 1. The skill describes the LP rule as parallel to the LLC rule. For LLCs it cites 6 Del. C. § 18-1107(d), marked "[verify current fee and date]". For LPs it cites 6 Del. C. § 17-1109, marked "[verify current]". Since requirements can change after the skill's build date, confirm the fee and date with your registered agent or the Secretary of State.